# Troubleshooting: the tool call shows, the MCP App does not

**Applies to:** developers testing their own MCP App (the interface rendered for an MCP tool call) in Claude Desktop.

**Symptom.** The conversation shows the tool call, but the app below it is invisible. This is the issue MCP App developers meet most often, and it usually comes from an absent `app.connect()` call or a zero-height iframe.

**Locate the app.** In Claude Desktop's Developer Tools, inspect the tool call element and find the iframe that sits inside another iframe. That inner frame holds your app.

**Check 1: connection.** A vanilla JavaScript app should set its handlers and then connect:

```javascript
import { App } from "@modelcontextprotocol/ext-apps";

const app = new App({ name: "My App", version: "1.0.0" });
app.ontoolresult = (result) => {
  // Handle tool results
};
await app.connect();
```

**Check 2: height.** The height can be zero when the container is still empty or when the app called `sendSizeChanged({ width, height: 0 })`. Confirm that the root element has explicit dimensions or content that gives it height.

**If neither explains it.** When the server runs locally, for example through `claude_desktop_config.json`, and can also serve Streamable HTTP, expose it through a tunnel and add it as a custom connector too. On Team and Enterprise plans, an Owner adds the connector for the organization. Turn it on in a chat and compare the same tool call across both connections, then send feedback describing what you tried and saw.

**Warning.** A server without sign-in lets anyone who reaches the tunnel's URL call its tools. Close the tunnel as soon as you finish.